A user speeding up a Claude API workload may care about one wait most while also capping a second one. The main wait and its percentile are written down before comparisons on the eval begin, and the cap on the second wait is judged by the test that the quality bar uses. Any target gets a definition too: one example requires the point estimate to be below the target in each pass, a pass being one run of the candidates over the same tasks. All of this forms the first decision rule of a measured latency search.